**A Claude CLI setup for a Windows PC**

On a Windows PC, a workable arrangement for Claude API development puts three things inside Windows Subsystem for Linux (WSL): the `ant` command-line tool, the sign-in made with it, and the code. The code belongs there because a sign-in performed in WSL is found only by code running in WSL. Installation uses the same curl script that serves Linux and macOS:

```bash
curl -fsSL https://platform.claude.com/install/ant.sh | sh
```